**Listing a user's cloud recordings over Zoom MCP**

Getting a user's Zoom cloud recordings as a list takes an OAuth token with the scope `cloud_recording:read:list_user_recordings` and a value for `userId`, the only mandatory parameter. Seven more parameters are available: `from`, `to`, `meeting_id`, `trash`, `trash_type`, `page_size` and `next_page_token`. In the Zoom plugin's `zoom-mcp` skill, found in Anthropic's knowledge-work-plugins repository, the tool for this job is `recordings_list`.

```text
recordings_list
  userId: "me"
  from: "2026-03-01"
  to: "2026-03-06"
```